A dialog that Claude Code forwards to Remote Control or an SDK host is canceled if no answer comes back within a waiting period. To change the length of that wait, set `dialogExpiry`. The key belongs in your user file, `~/.claude/settings.json`, or in your organization's managed settings. A project's `.claude/settings.json` and `.claude/settings.local.json` fall outside its scope.